**Q: I'm new to Claude in Microsoft Foundry. With a deployment set to "Hosted on Azure", where do my prompts and the model's replies actually get processed? And if anything is kept, where does it sit?**

On Azure infrastructure, in both cases. For deployments hosted on Azure, Anthropic processes prompts (what you send) and completions (what Claude returns) on Azure infrastructure, and it stores any retained content there too. Retained content includes material that Anthropic's safety systems have flagged so that Anthropic can review it. In other words, flagged content is stored on Azure, and Anthropic is the reviewer. This description applies to the "Hosted on Azure" option; under "Hosted on Anthropic", inference runs on Anthropic infrastructure.